An insurance-quote startup's validation script rejects a log record as malformed: the hosts are present, but the lists of ports and request methods contain nothing.

That record is valid. In a Claude Tag rule event from the Activity Feed, such as `ccr_agent_proxy_rule_created`, an empty `ports` field says that the domain entry matches every port, and an empty `methods` field says that it matches every method. The script should accept both and label them "all".

That label is unreliable in one case. When an organization uses a customer-managed encryption key, or couldn't be checked for one, rule events keep their IDs while fields such as `hosts` and `methods` are empty no matter what changed. An empty `methods` then reveals nothing about the entry. The Claude Tag API is in beta for Claude Enterprise organizations, and the feed records changes while the Compliance API is on.